Before touching anything in the Claude Console, the engineers of a weather-aware farm-planning tool ask a manager for sign-off, afraid that any edit will freeze sign-ups. The rule slows down a security task: changing how their server proves its identity to Anthropic.

That caution is wider than it needs to be. Their product is a live Linked billing app in the Claude Platform OAuth beta, through which customers connect their organizations and pay for the requests billed to them. Anthropic reviews only four kinds of edits to a live app: the name, the logo, the homepage, and the redirect URIs. Client authentication and the app's permissions are outside that list, so changing them starts no review. For an organization that Anthropic invoices for API usage, even those four edits go through without one. The beta's behavior can still change.